**Transport agnostic (MCP)**

"Transport agnostic" describes a key strength of the Model Context Protocol (MCP): an MCP client and an MCP server can talk to each other using different communication methods. The transport is the method that carries their messages, such as standard input/output, HTTP or WebSockets. MCP defines standardized message types, and these keep the components working together regardless of which transport lies underneath.